**Q: My understanding is that Anthropic's compliance-check skill expects a processor to act only on the controller's documented instructions and to help with data subject requests. Correct?**

Correct on both points, with one exception: processing only on documented instructions allows a carve-out for legal requirements. These items come from the Data Processing Agreement (DPA) checklist in the compliance-check skill of Anthropic's legal plugin. The checklist also verifies that personnel authorized to process the data have committed to confidentiality, and that appropriate technical and organizational security measures are described, with reference to GDPR Article 32.

The duty to assist goes further than data subject requests. The processor should also help the controller with security obligations, breach notification, data protection impact assessments (DPIAs) and prior consultation. The skill assists with legal workflows and does not provide legal advice.